**Could someone abuse URL-based client IDs in MCP to flood a third-party site with traffic from lots of auth servers?**

In principle, yes. SEP-991, the Model Context Protocol proposal created 2025-07-07 (status Final, kept as a historical record), considered this for OAuth Client ID Metadata Documents, where a client's ID is an HTTPS URL that the authorization server fetches. An attacker could direct a pool of authorization servers at a non-MCP server. The proposal judged this an unlikely distributed denial of service vector for two reasons. The fetch gives no amplification, since the bandwidth the attacker spends on a request is about the same as what reaches the target. Each authorization server can also cache the fetched metadata aggressively.